A 3D-printing service written in Go generates slicer settings for customer parts. For the first request of each large job, the owner wants the fast model to get a plan from a stronger one every time, and wording in the prompt has not been dependable.

The advisor tool (beta, header `advisor-tool-2026-03-01`) lets an executor model consult an advisor model, and the call can be forced per request with this tool choice:

```json
{"type": "tool", "name": "advisor"}
```

In Go and C# the parameter is `ToolChoice`, in Java and PHP it is `toolChoice`, and its base name is `tool_choice`.

Two situations produce a `400 invalid_request_error`. One is an executor model that rejects forced tool use. The other is manual extended thinking, `thinking: {type: "enabled"}`, used in place of adaptive thinking. Check both before deploying.